**Design note: converting a prompt hook to an agent hook in Claude Code**

A team's `Stop` hook uses `type: "prompt"` to judge whether tests pass, but a prompt hook is a single LLM call. The proposal is to switch to an agent hook, which delegates the check to a subagent with tool access. Agent hooks are experimental, and command hooks are preferred for production workflows, so the team treats this as a trial.

**Configuration changes.** The `type` becomes `"agent"`, and `$ARGUMENTS` still stands in for the hook input JSON inside the prompt. The other prompt-hook fields carry over, with two differences: `continueOnBlock` doesn't exist for agent hooks, and the default timeout is a separate one. The proposal sets 120 seconds explicitly.

```json
{
  "hooks": {
    "Stop": [
      {
        "hooks": [
          {
            "type": "agent",
            "prompt": "Verify that all unit tests pass. Run `npm test` and check the results. $ARGUMENTS",
            "timeout": 120
          }
        ]
      }
    ]
  }
}
```

**Blocking behavior.** The subagent answers `{ "ok": false, "reason": "..." }` to block and `{ "ok": true }` otherwise. Losing `continueOnBlock` removes a choice: Claude Code handles every agent-hook block as it would a prompt hook with `continueOnBlock: true` on that event. For `Stop`, Claude gets the reason and keeps working.

**Permissions.** The subagent operates in `dontAsk` mode, so a command that needs approval is denied. The rollout therefore includes an allow rule such as `Bash(npm test *)`, which lets the hook execute the test suite before Claude is allowed to finish.